Listing the PAR, token and revocation URLs as audiences so that one JWT covers all three endpoints breaks two Claude Platform OAuth (beta) rules: only one audience is allowed, and full endpoint URLs are the wrong kind of value. The client ID is wrong too. Open the app's **Client authentication** tab and copy **Expected audience** (an example value is `https://auth.claude.com`). The identity provider should place that value in the client assertion's `aud` claim.